**TypeScript sketch: two predicates for tracing one Claude Admin API key**

After a key leaks, the Compliance API's Activity Feed is queried by activity type and then filtered in client code by `actor`, the object that identifies who performed an activity. An Admin API key can appear as two kinds of actor, so this TypeScript uses two predicates.

```typescript
type Activity = {
  actor: { type: string; api_key_id?: string; admin_api_key_id?: string };
};

// For a query with activity_types[]=compliance_api_accessed
const isComplianceCall = (a: Activity, apiKeyId: string) =>
  a.actor.type === "api_actor" && a.actor.api_key_id === apiKeyId;

// For a query without that filter
const isAdminCall = (a: Activity, adminApiKeyId: string) =>
  a.actor.type === "admin_api_key_actor" &&
  a.actor.admin_api_key_id === adminApiKeyId;
```

`isComplianceCall` finds the key's calls to the Compliance API. It applies to a Compliance Access Key as well as an Admin API key, and it runs over results fetched with `activity_types[]=compliance_api_accessed`.

`isAdminCall` needs the unfiltered query, because an Admin API key's calls to the Admin API are recorded under other activity types. Its ID is a separate argument for a reason: `admin_api_key_id` has a different prefix from the same key's `api_key_id`.

The first predicate doesn't yield a complete history. Some Compliance API calls leave no activity even when they succeed, so zero matches is no evidence that the key sat idle.

Delete the leaked key before running any of this. A Console Admin API key is listed and deleted at `platform.claude.com/keys/admin-keys`, where it has no selectable scopes to review. A Compliance Access Key is deleted in the **Keys** section of claude.ai's API settings page (**API** under **Organization settings**), and the **Scopes** column there shows what it held.